Priya runs operations for a small logistics firm whose engineering lives on AWS. She wants a script that sets up a new AI assistant for route questions and then prints every assistant the team already has, so nobody builds a duplicate.

The beta Claude Managed Agents API for Amazon Bedrock covers both jobs on one path, with the HTTP method deciding which one runs. A `POST` creates an agent, and a `GET` lists agents:

```
POST /anthropic/v1/agents
GET  /anthropic/v1/agents
```

Her script sends the `POST` to create the route assistant, then sends the `GET` to produce the inventory. Neither call needs an agent ID in the path, because both address the collection of agents rather than a single one.